**Which surfaces have plugin attribution**

Plugin usage can be attributed to just three surfaces: Claude Code, Cowork, and Chat and Cowork unified, the name for Cowork's features inside claude.ai chat. The Claude API's Get Plugin Usage endpoint identifies them as `claude_code`, `cowork` and `chat_cowork_unified`. Filtering on the last of these works only where Chat and Cowork unified is available. The three values belong to the `product` dimension, used for filtering and for grouping.

```
GET /v1/organizations/analytics/plugins?date=2026-03-02&group_by[]=product
```